Priority access at high traffic times is a feature of Claude's Max, Ultra and Team plans and of both Enterprise plans, self-serve and sales-assisted. Free and Pro do not have it. Usage credits follow a different pattern: Pro, Max, Ultra and Team offer them, Free does not, and Claude's pricing page marks them "n/a" (not applicable) for both versions of Enterprise.